Sometimes the party waiting on a client tool in a Claude API turn is a running program rather than Claude. Code inside the `code_execution` tool has called one of the developer's tools and halted until the answer arrives. The developer returns `tool_result` blocks and passes back the `id` from `container`, and the code picks up where it stopped, unlike a deferred server tool that has yet to begin. The `tool_use` block's `caller` field identifies this arrangement, called programmatic tool calling.